Pass the real location, not a link, when you validate a folder of Claude Code skills, agents, or commands. If the `skills`, `agents`, or `commands` folder given on the command line turns out to be a symlink, or the `.claude` folder that contains it is one, the result is an error and none of its contents are examined. This rule belongs to the `claude plugin validate` shell command.